**Cowork requirements in Claude Desktop on 3P**

Cowork in Claude Desktop on 3P (the desktop app running on a third-party cloud provider) requires hardware virtualization. Windows devices need two more things: the Virtual Machine Platform feature and an installation from the `.msix` package. Installing that package takes administrator rights. Admins should run the Cowork readiness check on each hardware model in their fleet, and they should allow time to package the app and test automated deployment with the team that manages devices.